Karaoke, covers, practice and remixes are the four uses that MegaScenes names for a pair of audio files: a song's instrumental on its own and its vocals on their own. Both files come from splitting a track held in the user's MegaScenes library, and the Claude marketplace plugin that performs the split is Vocal Remover.